A finished Claude project whose conversations might be useful again can be moved out of the way without losing access to them. The way to do this is to archive it, using the "..." button at the project's upper right and confirming. It then sits at the bottom of the main list and can be opened from the Projects page's archived projects tab. Deleting it later takes an extra step, because unarchiving must come first.